To find out whether replies really arrived at the quicker rate, an engineer on a live trivia-hosting app timed each call with a stopwatch wrapper and guessed from the result. Network noise made the guesses unreliable. The Claude API reports the answer directly. Fast mode, which a request opts into with `speed: "fast"`, runs the same model with up to 2.5x higher output tokens per second, and the response's `usage` object carries a `speed` field holding either `"fast"` or `"standard"`. In the Python SDK the value is `response.usage.speed`, so the engineer can log it and delete the timer:

```python
client = anthropic.Anthropic()

response = client.messages.create(
    model="claude-opus-5-5",
    max_tokens=1024,
    speed="fast",
    messages=[{"role": "user", "content": "Write a bonus geography question"}],
)

print(response.usage.speed)  # "fast" or "standard"
```